**Will a tool call awaiting permission eventually give up? (Claude Managed Agents)**

It will not. In Claude Managed Agents, the hosted agent service from Anthropic, a call that has been paused for permission waits with no time limit. Suppose an agent tries to run a `bash` command and the resulting tool-use event carries `evaluated_permission` set to `ask`: an hour of silence from the client leaves that command exactly where it was. Clients are therefore written to respond as each of these events comes in, by sending `user.tool_confirmation`.